`internal_error` is one of three reasons that an Inference hooks record in the Activity Feed (Claude Enterprise) can give for a request that proceeded without a verdict, and it points to a failure on Anthropic's side. The other two are `endpoint_timeout` and `endpoint_error`, the latter covering any other problem calling your AI security server. Such records exist only while **Enforce verdicts** is on and **Mode** is **Allow the request**.